**Review notes: an eval for a retrieval agent**

These notes review an eval meant to test whether an agent built on the Claude API can retrieve information with its tools. Scores are high. The review asks whether they could be high without the work being done.

**1. The few-shot examples were pasted from the golden set.** The golden set holds the expected answers, and copy-pasting from it is a common cause of label leakage. Leakage means that the expected answer, or a near-paraphrase, appears somewhere the model can see. Please check the other visible places too: the prompt, the system message, each tool description and any file the agent can read.

**2. Most questions concern real, named entities.** A model may answer those from parametric memory, the knowledge stored in its weights, although the intent is to test retrieval or tool use. To measure whether it can do the work, pick subjects obscure or synthetic enough that recall alone does not carry the case.

**3. No trivial baseline was run.** Annotation artifacts are surface patterns, such as question length, keywords or option order, that allow a good score without solving the task. Run a no-op baseline or a majority-class baseline, which always gives the most common label. A result well above chance shows that the eval is partly measuring the artifact.

**4. Success is defined as "a good answer."** Two independent domain experts shown one output should reach the same pass or fail verdict. This criterion admits reasonable disagreement, so grader opinion enters the score as much as capability does.